An incoming second-year opens the transition memo for her new case and finds a line in capitals telling her to check with the professor. A friend at another clinic saw no such line. Both clinics use the `/semester-handoff` skill from Anthropic's claude-for-legal legal-clinic plugin, but they chose different supervision styles in `CLAUDE.md`. Under configurable flags, memos carry "CHECK WITH [PROFESSOR] BEFORE RELYING"; the professor reviews informally, and the student is responsible for checking in. So she should go to the professor herself before relying on the memo. Her friend's clinic uses lighter-touch, where memos carry the standard AI-assisted label and the professor reviews through the clinic's existing structure. In that style, case-closing memos still route to the professor before closure.